Read-only access to six kinds of content is the starting point for Microsoft 365 in Claude Desktop. Mail comes from `Mail.Read` and `Mail.Read.Shared`, the calendar from `Calendars.Read` and `Calendars.Read.Shared`, files from `Files.Read.All`, sites from `Sites.Read.All`, Teams chat from `Chat.Read`, and online meetings from `OnlineMeetings.Read`. All eight need approval on the Entra app registration. They come pre-selected and marked **Default** in the **Access** picker of the Microsoft 365 connector's card on the Claude for Government Config page.